**What is Perspective AI in the Claude marketplace?**

Perspective AI is a connector in the Claude marketplace for finding out why customers subscribe, stay or cancel. With it, Claude can design and field AI-moderated interviews with a company's customers, meaning conversations that an AI interviewer conducts with each person. Claude can then read the themes that emerge and the transcripts behind them. The connector puts Claude at the controls of Perspective AI's customer research service, so the person using it describes what they want to learn and Claude builds and runs the study.